**Serving your own customers on the Messages API**

A software vendor with Claude inside its product can have each customer cover that usage through the customer's own Claude organization, an arrangement named linked billing. Passing on Enterprise Frontier Safeguards (Zero Data Retention with Claude's most capable models) requires an approved company and eligible customers, and the feature is Enterprise Frontier Safeguards for customer traffic. Both are part of the Messages API. Directing a request to the organization's Priority Tier capacity is a separate need, met on Claude Platform by service tiers.